A help desk lead at a logistics company wants a lookup box where agents type "Maria" and see every matching Zoom account. The engineer assigned to it expects to send the name to Zoom and get the matches back. The partner-built Zoom plugin, in Anthropic's knowledge-work-plugins GitHub repository, warns about this assumption in the user management doc of its rest-api skill.

That doc says "search by first name" is not always supported as a direct filter in the Zoom REST API, and that a developer may need to page and filter client-side. In practice, where the direct filter is unavailable, the engineer lists users with pagination, fetching one page of results after another, and compares first names in his own code. Listing users with pagination is one of the common tasks that the same doc covers.